**Q: I figured Anthropic's official plugin marketplace for Claude Code would be at `marketplace.anthropic.com`, so I used that as the source. It was refused. What should I enter?**

Use `anthropics/claude-plugins-official`. That is the source for the official marketplace, the catalog Claude Code installs official-marketplace plugins from. In a session, add it like this:

```text
/plugin marketplace add anthropics/claude-plugins-official
```

Claude Code doesn't accept `marketplace.anthropic.com` as a marketplace source. Giving it that value fails with one of two messages, `Invalid marketplace source format` or `That isn't a marketplace source`. If you saw either one after entering that address, switching to the source above is the fix.